**Where the low-effort token profile for screening comes from**

Screening Claude model tiers for cost requires a billed-token profile at low effort, known as low-effort billing texture, to multiply by each tier's token prices. An eval-driven cost search normally has this profile without paying again. Earlier, to learn how sensitive the workload is to effort, it ran the old model at another effort level. Those same runs yield the texture that the cost-plausibility screen needs. They are the old-model cells of the round-0 diagnostic, and one purchase serves both purposes.